**Q: Exported `CLAUDE_CODE_EFFORT_LEVEL=auto`, but `/effort status` in Claude Code shows `Effort level: auto (currently medium)`. Fix?**

That output tells you a level is still being sent. To have Claude Code send none, lift any cap on your effort level. There are two kinds to check:

* **The `maxEffortLevel` setting**, which keeps effort at or below a level. Remove it, or set it to `max`.
* **A per-role limit in your organization.** Ask an organization admin to raise it to `high` or above, and restart Claude Code afterward.

Then run `/effort status` again. A plain `Effort level: auto` confirms that no level is sent, so the API's default applies on a supported model. Versions before v2.1.304 printed `Effort level: auto (currently high)` even when nothing was sent.